**Q: New admin here. Where do I choose whether a Claude organization plugin gets installed automatically or is just offered?**

That choice is called the installation preference, and you set it per plugin. Owners and Primary Owners on Team and Enterprise plans can do this, as can Enterprise members whose custom role includes managing the organization's libraries.

1. Go to Organization settings > Plugins & skills and click the "Inventory" tab.
2. Find the plugin and click the menu button at the end of its row.
3. Click "Default access," then pick an option under Install.

The four options are "Installed by default," "Available to install," "Not available" and "Required." Members receive the change on their next session or plugin refresh, so someone mid-session may not see it right away.